**`in_span` as the outer layer of a Claude API trace (Ruby)**

`in_span`, called on an application's OpenTelemetry `tracer`, opens a named span around a Ruby block. When the block calls the Anthropic Ruby SDK, three spans nest: the application's span contains the SDK span, and the SDK span contains the API span from the Claude API. That nesting connects API spans to the application's own traces. Here the outermost span is named `"summarize_issues"`, and the SDK call that sends a session event goes where the comment is.

```ruby
tracer.in_span("summarize_issues") do
  # ... send the session event ...
end
```